**Q: Where does the Rust MCP tutorial client set up checking of structured tool results? I don't see rmcp doing it.**

rmcp, the Rust library for the Model Context Protocol (MCP), does not validate results, so the Rust client in the 2026-07-28 tutorial prepares validation itself while connecting. It loops over the listed tools and skips any tool without an output schema. For the others, it compiles a validator with the `jsonschema` crate from `tool.output_schema`, then stores it in the `output_schemas` map under the tool's name.

```rust
for tool in &rmcp_tools {
    let Some(schema) = &tool.output_schema else {
        continue;
    };
    let schema = Value::Object(schema.as_ref().clone());
    let validator = Validator::new(&schema).with_context(|| {
        format!("Failed to compile output schema of tool {}", tool.name)
    })?;
    self.output_schemas.insert(tool.name.to_string(), validator);
}
```

A schema that fails to compile makes `connect_to_server` return an error. The field's type is `HashMap<String, Validator>`.